A `tool_use` content block with the `view` command is what the Claude API response carries at the examination step of the text editor tool flow, ahead of any edit. Take claude-opus-5-6 and the prompt "There's a syntax error in my primes.py file. Can you help me fix it?" Claude assesses what it needs to look at and asks to view a file or a directory. A file request has this shape:

```json
{
  "type": "tool_use",
  "id": "toolu_01A09q90qw90lq917835lq9",
  "name": "str_replace_based_edit_tool",
  "input": {
    "command": "view",
    "path": "primes.py"
  }
}
```